A prompt fetched through your own Model Context Protocol (MCP) client can fill the `messages` of a Claude request once its messages are in Claude API format. In the Anthropic Python SDK, `mcp_message` performs that conversion. Below, inside an async function, `client` is an `AsyncAnthropic` instance and `mcp_client` is an initialized MCP session:

```python
from anthropic.lib.tools.mcp import mcp_message

prompt = await mcp_client.get_prompt(name="my-prompt")
response = await client.beta.messages.create(
    model="claude-opus-5-6",
    max_tokens=1024,
    messages=[mcp_message(message) for message in prompt.messages],
)
```

The equivalents are `mcpMessages(messages)` in TypeScript, `BetaMcp.Messages(messages)` in C#, `mcp.ToMessage(message)` in Go, `BetaMcp.mcpMessages(messages)` in Java, `BetaMcp::message($message)` in PHP and `Anthropic::Mcp.message(message)` in Ruby.